**Avoiding the 72-hour wait for a Claude Office manifest update**

Updates to a centrally deployed Office add-in can take up to 72 hours to reach users, while first-time deployments have a 24-hour SLA. An admin who cannot accept the longer wait can make an update count as a new deployment. Anthropic's claude-for-msft-365-install plugin describes this in its debug command: generate a UUID with `uuidgen` on macOS or Linux, or `[guid]::NewGuid()` in PowerShell, put it inside the `<Id>` element of `manifest.xml`, and upload the file again. M365 Admin Center and all clients then see a brand-new add-in, and rollout is usually much faster than 24 hours. The technique is redeploying with a fresh `<Id>`.